**Is there a Claude plugin with a Swift example for joining a Zoom session on iOS? Where would I find it?**

Yes. The Zoom plugin, kept at `partner-built/zoom-plugin` in the GitHub repository anthropics/knowledge-work-plugins, is a Claude plugin for planning, building and debugging Zoom integrations. It helps choose the right Zoom surface, shape implementations and debug failures. Its `video-sdk` skill includes a Swift example titled "iOS Session Join Pattern", stored inside the plugin directory at `skills/video-sdk/ios/examples/session-join-pattern.md`. That file holds one function that joins a Zoom Video SDK session from an iOS app, followed by two short notes on when to start media and on handling token expiry.